**We page on-call for every `credential_already_exists` from the Claude Tag API. Is that overkill?**

Sometimes, because the right response depends on how you got the error. This `409` from the Claude Tag API (beta, Claude Enterprise only) says that the Bundle already has a credential with the same hosts and path prefixes, and `error.details.credential_id` identifies it.

After a resent request to add a credential, the match is usually the credential that your own first request created. Nothing more needs doing.

Any other case deserves a look. Read the existing credential before you change it, since it might hold a secret that belongs to someone else, and you can't restore that secret once it's gone.